A developer for an online marketplace faces two cases that look alike to a shopper. In one, a customer asks for a kettle that the store lists but has sold out of. In the other, a customer asks for something from a seller that the store does not serve. The developer is connecting the marketplace to the shopping agent in Anthropic's repository anthropics/commerce-agents.

The `backend.py` module of the `shopping_agent` package gives each case its own name. `Unavailable` means the item is in the catalog but out of stock, which fits the sold-out kettle. `NotOffered` means one item or seller is not served, which fits the second request. Both are held in the same module as `StorefrontBackend`, the piece that a deployment implements.